The SSE event stream of a Claude Managed Agents session has no replay, so reopening it does not resend what was missed. Reconnecting with consolidation covers the gap, and the same sequence applies to the first connection and to every reconnection:

1. Open the stream with `GET /v1/sessions/{id}/events/stream`.
2. Fetch the event list with `GET /v1/sessions/{id}/events`.
3. Dedupe the two sets by event ID.
4. Proceed with processing.

The stream is opened before the list is fetched.